A connection to https://ai.tres.finance/mcp, the address of the TRES Finance MCP server, has to be in place before Claude can onboard wallets or exchange accounts into Tres Finance through the TRES Finance plugin for Claude Code. Wallet creation happens through the TRES MCP API. The skill that declares this prerequisite is tres-wallets-upload, whose `compatibility` line reads "Requires TRES Finance MCP connected (https://ai.tres.finance/mcp)".